**Permissions and secrets to check when MCP Registry login breaks**

When a GitHub Actions job cannot authenticate to the MCP Registry, there are two things to inspect. If the job signs in through GitHub OIDC, the recommended method, its `permissions` block has to include this line:

```yaml
id-token: write
```

The other place to look is the secrets, for example `MCP_GITHUB_TOKEN` (a GitHub Personal Access Token) or `MCP_PRIVATE_KEY` (the Ed25519 private key used for DNS authentication). These checks are the response to the error message "Authentication failed". The MCP Registry is currently a preview service.